The getting-started skill is one of two skills in Ad Library by Markifact, a Claude marketplace plugin. It teaches how to use the Markifact plugin to discover and run marketing operations, how to select connections and accounts, and how to work with files. Its description says to use it for onboarding or for guidance on the plugin's workflow.